**Decision guide: where a Zoom Contact Center question belongs in the Zoom plugin**

The partner-built Zoom plugin in Anthropic's `anthropics/knowledge-work-plugins` repository divides its guidance among skills. The `contact-center/ios` skill covers the Zoom Contact Center SDK for iOS and names two other skills that it commonly chains to. The cases below show which one fits a given task.

**The task is a native iOS integration.** Stay with `contact-center/ios`. It lists four SDK services, which are `chatService`, `zvaService`, `videoService` and `scheduledCallbackService`. The skill is marked `user-invocable: false`, and it declares trigger phrases. Three of them name the product or its manager class with the platform: "contact center ios", "zcc ios" and "zoomccinterface ios". The other three are "handleRejoinVideoOpenURL", "zoomccservicedelegate" and "scheduled callback ios".

**The task concerns the rejoin flow on iOS.** This also belongs to `contact-center/ios`, and one of the skill's "hard guardrails" applies directly: "Keep rejoin URL handling connected to the video service path." Of the four services, `videoService` is the one for video.

**The task is a Contact Center app that runs in the Zoom client.** Follow the chain to the `zoom-apps-sdk` skill, which `contact-center/ios` links as `../../zoom-apps-sdk/SKILL.md`.

**The task is about OAuth or identity.** Follow the second chain to the `oauth` skill, linked as `../../oauth/SKILL.md`.